Making a Zoom Rivet chatbot respond to a slash command takes a command name and an async function to run. In the multi-client example of the Zoom plugin's rivet-sdk skill, that function destructures `say` to send a reply and `payload` when it needs a value such as `payload.userId`. The `help` handler runs `await say("Rivet bot ready.");`, and the `channels` handler takes `{ say, payload }`. Name and handler are both passed to a method on the `ChatbotClient` instance:

```javascript
chatbotClient.webEventConsumer.onSlashCommand(name, handler)
```